**Q: I want the exact tool names. Which ones in OKX-Global-ATK-Simple deal with the account?**

The Claude marketplace listing for OKX-Global-ATK-Simple, the plugin with a read-only connector to the OKX crypto exchange, shows eleven tools that begin with the `account_` prefix:

- `account_get_asset_balance`
- `account_get_balance`
- `account_get_bills`
- `account_get_bills_archive`
- `account_get_config`
- `account_get_max_avail_size`
- `account_get_max_size`
- `account_get_max_withdrawal`
- `account_get_positions`
- `account_get_positions_history`
- `account_get_trade_fee`

All eleven follow the `account_get_` pattern. Watch the near-duplicates when you refer to them: `account_get_bills` and `account_get_bills_archive` are separate tools, and so are `account_get_positions` and `account_get_positions_history`.